**`summaries` and `actor.email`: names dropped from Enterprise Analytics responses**

`summaries` and `actor.email` are the old names of two Claude Enterprise Analytics API response fields, and API version `2026-10-21` stops returning them.

| Response | Old | New |
| --- | --- | --- |
| Activity summaries | `summaries` | `data` |
| Per-user usage report | `actor.email` | `actor.email_address` |
| Per-user cost report | `actor.email` | `actor.email_address` |

Parsing code written for `2023-06-01` has to switch to the new names as part of the upgrade.